**Code execution and web search**

Code execution and web search are two tools that Anthropic provides for use with the Messages API. Both of them run on Anthropic's side. A developer adds them to an agent that uses tools so that Claude can execute code or search the web, and the running of these two tools takes place at Anthropic and not in the developer's own application. They belong to a larger set of Anthropic-provided tools, which also includes computer use.